**Q: Already ran `gcloud auth login`. Is that the only sign-in between Anthropic's download and real EFS buckets?**

There's a second one: `gcloud auth application-default login`, run before Terraform. For Enterprise Frontier Safeguards (EFS, beta) on Claude models on Google Cloud (Google managed), begin by unpacking the Terraform module that Anthropic sends after approval:

```bash
mkdir module && tar -xf download.tar -C module
```

Check the files as `module/cms-setup/README.md` describes. With your `main.tf` saved beside the `module` folder, create the buckets using Terraform 1.9 or later:

```bash
gcloud auth application-default login
terraform init
terraform plan -out=efs.plan
terraform apply efs.plan
```

The overall setup also requires the gcloud CLI signed in with `gcloud auth login`, plus the `ant` CLI and `jq`.